**When the toolset says one policy and a single tool's config says another, which wins? And what if I leave the policy off the tool's config?**

The per-tool setting wins. In Claude Managed Agents on Amazon Bedrock (beta), a toolset has a policy in `default_config.permission_policy`, and an entry in its `configs` list can carry its own, which overrides the toolset's.

An entry that you send with no policy doesn't stay blank. It's saved with the policy that the toolset has in that same request. For example, if the request sets the toolset to `{"type": "always_ask"}` and includes an entry without a policy, the entry is stored with `always_ask`. If you later read that entry and send it back, it keeps the stored policy even when the toolset's changes.